Shoppers ask a used-car comparison agent to weigh a dozen models, and Claude works through the job with server tools. On the biggest comparisons the response arrives before any verdict, so the developer throws it away and starts over.

Starting over isn't the fix. In the Claude Messages API, a server-tool loop has an iteration limit, and a response that reaches it ends with `stop_reason: "pause_turn"`. Sending the assistant content back lets Claude continue. In Python:

```python
if response.stop_reason == "pause_turn":
    messages.append({"role": "assistant", "content": response.content})
    response = client.messages.create(
        model="claude-opus-5-6",
        max_tokens=4096,
        messages=messages,
        tools=tools,
    )
```

The new response has its own `stop_reason`, which the agent checks in the same way. A request that enables Resumable Messages (beta), where one turn can span several requests, uses the Resumable Messages steps for `pause_turn` instead of this pattern.